A developer at a travel booking site is importing a large history of Claude organization events into a search index. To speed things up, she plans to request 20,000 records per call and to split the saved bookmark string apart so that she can jump ahead.

Neither shortcut works with the Compliance API's Activity Feed. The maximum `limit` for each page is 5,000, under both window polling and cursor-driven reads. Cursor values, the markers that record a position in the feed, are opaque strings that clients must not parse. She stores each one and sends it back unchanged.

For a backfill, the response's `last_id` is passed as `after_id`:

```bash
curl --fail-with-body -sS -G \
  "https://api.anthropic.com/v1/compliance/activities" \
  -H "x-api-key: $ANTHROPIC_COMPLIANCE_ACCESS_KEY" \
  -H "anthropic-version: 2026-10-21" \
  --data-urlencode "limit=5000" \
  --data-urlencode "after_id=$LAST_ID"
```

She repeats the call until `has_more` is `false`.